The developer of a book-club app for iPad has Claude answering questions through Apple's framework. Now he wants to set how long requests may take, let Claude use web search, and confirm which address the app calls. He is considering wrapping everything in custom networking code.

All three settings already live in one place in Claude for Foundation Models, the beta Swift package for the OS 27 betas. Along with `name` and `auth`, the initializer of `ClaudeLanguageModel`, the type passed to `LanguageModelSession`, takes three more arguments. The `baseURL` argument sets the address and defaults to `https://api.anthropic.com`. The `timeout` argument sets the timeout. The `serverTools` argument configures server-side tools, a category that includes web search and code execution. He supplies the ones he needs when he creates the model.